**Same `skill_id`, same files? Not quite**

*If my continuation after `pause_turn` names the identical Skill and version, Claude lands back in the same working environment, right?*

No. The `skill_id` tells the Claude Messages API which Agent Skill to use, while the container ID identifies the code execution environment holding the work. When you continue a response whose stop reason is `pause_turn` (a paused long-running Skill operation) and leave the container ID out, the request runs in a new container. Any files the Skill produced earlier in that turn are lost.

Put the ID from the paused response in the same `container` object as your Skills. In the Python SDK:

```python
container={
    "id": response.container.id,
    "skills": [{"type": "anthropic", "skill_id": "pptx", "version": "latest"}],
}
```